Five search terms help an enterprise reviewer see whether an Agent Skill reaches outside: `curl`, `fetch`, `http`, `urllib` and `requests.get`. The search runs over scripts and instructions alike, and each external URL the Skill mentions gets checked against the domains it is expected to lead to. Because such calls, URLs and API endpoints could be used to exfiltrate data, they fall under the High-concern indicator named network access patterns.